**Division of work on a customer-held EFS key**

A customer-held key in Enterprise Frontier Safeguards (EFS) is one that Anthropic uses to encrypt certain data at rest, and two parties set it up. The customer creates a new key inside their own cloud account and returns its details. The platform company, which serves that customer through Claude Platform, registers the key with Anthropic. The platform also takes on the parts of the customer-managed encryption key (CMEK) guide headed "In Claude" and anything involving the Claude Console, so the customer skips those.